Setting `allow_mcp_servers` to `true` gives a Claude Managed Agents (beta) sandbox on `limited` networking outbound access to the MCP server endpoints configured on the agent, on top of whatever `allowed_hosts` already lists. The field is `false` unless set. Its spelling differs by SDK: Java uses `allowMcpServers`, PHP uses `allowMCPServers`, C# uses `AllowMcpServers`, and Go uses `AllowMCPServers`. A Python SDK example:

```python
environment = client.beta.environments.create(
    name="mcp-access",
    config={
        "type": "cloud",
        "networking": {
            "type": "limited",
            "allowed_hosts": ["api.example.com"],
            "allow_mcp_servers": True,
        },
    },
)
```